`~~support platform` is the placeholder for the support platform category in the Customer Support plugin from `anthropics/knowledge-work-plugins`. It stands for whichever support tool the user connects. Intercom is the server that the plugin includes for this category. Three further products appear in the plugin's `CONNECTORS.md` as other options: Zendesk, Freshdesk and HubSpot Service Hub. Those three are listed as alternatives and are not among the category's included servers.